**The Zoom Plugin's API Architecture reference**

The Zoom Plugin is a partner-built Claude plugin kept in Anthropic's knowledge-work-plugins GitHub repository, under `partner-built/zoom-plugin`. It is meant for planning, building and debugging Zoom integrations. Its rest-api skill includes a reference titled API Architecture, stored at `skills/rest-api/concepts/api-architecture.md`. That reference sets out core design patterns for the Zoom REST API in five areas: base URLs, regional routing, identifiers, time formats and request conventions.